**Five mistaken assumptions about files on a self-hosted Claude Managed Agents server**

The Files API is in preview on self-hosted servers, where file requests carry the beta `self-hosted-files-2026-12-09`.

**"An extra beta is harmless, so send it everywhere."** The hosted service refuses this one. It belongs only on requests to your own server.

**"The SDK client can be configured with it once."** The beta is passed with each SDK call instead. The beta that the SDK adds for you is the Managed Agents one, on session calls. With cURL, the files beta goes in the `anthropic-beta` header.

**"When the session is idle, the agent's files are safe."** A session can go idle before the server has stored its outputs, and deleting the session deletes them. After the turn ends, wait for the outputs to sync, look for errors, and only then list and download.

**"Everything in the file list can be downloaded."** The list for a session includes your own uploads, which can't be. Test `file.downloadable`.

**"A file name identifies a file."** Names can repeat, so save each output under its ID.

This Python loop, with the client pointed at your server, respects the last two points:

```python
client = Anthropic()
session_id = os.environ["SESSION_ID"]
betas = ["managed-agents-2026-04-01", "self-hosted-files-2026-12-09"]

for file in client.beta.files.list(scope_id=session_id, betas=betas):
    if file.downloadable:
        with client.beta.files.with_streaming_response.download(
            file.id, betas=betas
        ) as content:
            content.stream_to_file(file.id)
        print(f"Saved {file.filename} as {file.id}")
```

`scope_id` takes the session's ID, and `betas` appears on both the list call and the download call.